**Q: What did `claude plugin validate` gain in Claude Code 2.1.333?**

It gained two kinds of output. The first is a `Runs` list, which shows the commands and servers that a plugin's or a marketplace's own files name:

```bash
claude plugin validate
```

The second appears in the JSON output. For a mod, meaning plugin code that hooks Claude Code's events and calls its `$` APIs, the report now includes the names that the mod registers:

```bash
claude plugin validate --json
```

In that JSON output, calls that may register other names carry a mark, so a reader can tell where the listed names may not be the full set.